**Q: During a CRM cleanup with `crm-autopilot`, what does it check on each HubSpot deal, and what does it do about problems?**

The `crm-autopilot` skill in Anthropic's Small Business plugin handles each deal field by its own rule during cleanup. `dealstage` is read-only: the skill flags discrepancies but never changes the stage. It reads `amount` and flags it if a recent email or meeting implies a change. It reads `closedate` and flags it if the date is outdated. For `hs_next_step`, it reads the value and proposes updates. The deal's owner field, `hubspot_owner_id`, is displayed to the user and never changed.